# How to add a custom classifier to Claude Approvals

Claude Approvals, in public beta for organizations on Team and Enterprise plans, decides who has to approve a pull request from rules in a policy file. A custom classifier is a question that you write about a pull request and that a Claude model answers. You can try it on past pull requests to check its answers before merging it.

1. **Create the definition.** Make a folder under `.claude/classifiers/` whose name uses only lower-case letters, digits, and `_`. Inside it, save `def.yml` with the question and the answers that the model can pick. The folder supplies the name, so `change_risk` is written `repo/change_risk` in rules.
2. **Start it as advisory.** Open the root `.claude/approvals.yml`, find a rule that has a `verdict` and whose `paths` cover the files you want judged, and list the classifier under that rule's `advisory`. There it runs and is billed, yet decides nothing.
3. **Merge both changes together.** Put the definition and the policy edit in a single pull request, and Claude comments on it. An enforced rule produces a warning that says "rules still hold on these files", which does not block the merge. Merge when **Policy files in this change** in the comment reports no refusal.
4. **Look at real answers.** Let five minutes pass after the merge, then open a non-draft pull request that changes a file matching the rule's `paths`. The classifier's line is in Claude's comment under **Classifier results**, or in the summary of the Claude Approvals check under **Advisory classifiers (not counted toward this verdict)**.
5. **Promote it.** Make a rule depend on the classifier only after its answers have earned your trust.